# Telling `"init"` from `"maintenance"` in a hook (TypeScript Agent SDK)

When a hook input in the TypeScript Agent SDK has a `trigger` of `"init"` or `"maintenance"`, it belongs to the `Setup` event. Other events reuse the field name with different values: `PreCompact` and `PostCompact` have a `trigger` of `"manual"` or `"auto"`. The type that pairs `hook_event_name: "Setup"` with the init-or-maintenance choice is `SetupHookInput`, and two branches cover every case.

```typescript
function isInit(input: SetupHookInput): boolean {
  return input.trigger === "init"; // otherwise "maintenance"
}
```